Before opening an escape room booking site to the public, its developer copies the staff accounts from the staging database into production, stored Claude identifiers included. On launch day, none of the staff are recognized when they log in through Claude.

The copied identifiers came from a different OAuth app. In Sign in with Claude, a Beta Service, the ID token's `sub` claim identifies a person within one OAuth app only. It stays the same each time that person signs in to that app, and every other app receives a different `sub` for the same person. That includes a developer's own test and production apps.

The staging values will never match in production. The production back end should treat each staff member's `sub` as new, run its usual email check for an existing account, and store the production `sub` once the account is created or linked.